Opus pricing on Claude Platform held steady from Claude Opus 4.8 to Claude Opus 5 at $5 input and $25 output per million tokens (MTok), which puts Opus 5 at half the cost of Claude Fable 5.1. Claude Opus 5.5 then lowered it to $4 and $20, with cache reads at $0.20. Opus 5.5 is the previous Opus and is still served for long-running agentic coding and knowledge work. It keeps the 1M context, 128K output, tokenizer and feature set of Opus 5.